# Briefing: ground rules for contributors to anthropics/anthropic-cli

The repository anthropics/anthropic-cli holds `ant`, the official Claude Platform CLI. Four points in its CONTRIBUTING.md affect how a contribution should be made.

**Licensing.** Anyone who contributes agrees, by doing so, that their contributions are licensed under the Apache License, Version 2.0.

**Documentation.** The CLI's documentation is published at platform.claude.com/docs/en/api/sdks/cli. A person who wants something changed there is asked to open an issue with the suggestion.

**Generated code.** A generator produces most of the CLI's command code from the API spec. Modifications made to that code are kept between generations. They carry a risk, however: manual patches and the generator's own changes may collide in merge conflicts.

**The README demo.** A demo GIF appears at the top of the README. It is recorded with a tool called VHS (github.com/charmbracelet/vhs) from a tape, the file `.github/demo.tape`. Once the tape or the examples it shows have been changed, the GIF is recorded again with this script:

```sh
$ ./scripts/record-demo
```

These points send different changes down different routes. A correction to the published documentation starts as an issue. An edit to the demo's tape is followed by a new recording. A patch to generated command code survives regeneration but may conflict with generator output.